Aiko, chief of staff at a retail startup, opens a draft profit statement from her finance team and sees six columns of numbers, with revenue looking far too small. She needs to know how to read it across.

The draft follows the income statement template in the financial-statements skill of Anthropic's finance plugin, in the knowledge-work-plugins repository. That template uses a standard multi-column format with six columns: Current Period, Prior Period, Variance ($), Variance (%), Budget Amount and Budget Variance ($). The first four show this period, the earlier period, and the change between them in dollars and percent. The last two show the budgeted figure and the dollar gap against it.

The small revenue number has a simple cause, stated in the template's header:

```
(in thousands, unless otherwise noted)
```

Aiko multiplies each amount by a thousand unless a line says otherwise.